An astronomy club's observing-night planner began as single Messages API calls to `claude-opus-5-5`, each stating that the model should run in the US. Now it is being rebuilt as an agent on Claude Managed Agents, and the developer can't tell where that choice should go.

The setting keeps its name, `inference_geo`, which controls the geography where model inference runs, but the two products place it differently. With the Messages API, it is sent on each request or comes from a default set for the workspace. With Claude Managed Agents, it is pinned in the agent's model configuration, and that pin decides the geography serving model requests for sessions running the agent. A session that needs something else can override it at creation.

So the planner's agent gets `inference_geo` set to `"us"` in its model configuration.